**I've got five product pages open and want one comparison. Claude in Chrome only sees the tab I'm on, so I have to go through them one by one, right?**

No, Claude in Chrome can manage multiple browser tabs simultaneously. The extension has a designated tab group for Claude, and dragging tabs into that group lets Claude view and interact with all the grouped tabs at once. Drag your five product pages into Claude's tab group and ask for the comparison; you don't need to switch between tabs manually to compile the information. The extension works in Google Chrome on paid Claude plans and isn't supported on other Chromium-based browsers or mobile devices.